**`finding_id` and `scan_project_id` on fix session activities**

The `claude_code_security_vulnerability_fix_session_created` activity in the Compliance API feed (`GET /v1/compliance/activities`) logs a new Claude Code remediation session for a Claude Code Security finding. On it, `finding_id` is the tagged ID of the finding the session was created for, and `scan_project_id` is the tagged ID of the scan project the finding belongs to. Both fields are optional. Some events omit them, such as those recorded before the fields were introduced.